**Freezing a plugin catalog at one exact commit**

Jonah leads a platform team that shares Claude Code plugins from a git repository. He wants everyone on one reviewed state of the catalog, and he has been cutting a throwaway tag each time to achieve it.

A plugin marketplace's `ref` can do this directly. Claude Code 2.1.325 (November 13, 2026) changed `ref` to accept the full ID of any commit on a branch or tag, so Jonah can pin the marketplace to the commit he reviewed.

There is a compatibility cost. Clients older than 2.1.325 can't clone such a pin, so a marketplace pinned this way stops loading on them. Before switching, Jonah has teammates run `claude --version` to confirm that they are on 2.1.325 or later.